Questions, bug reports and suggestions about Anthropic's Rust SDK for the Claude API all travel by the same route. Whether you are unsure how `auto_pager()` works, have found a fault in the beta `anthropic` crate or have an idea for it, you open a GitHub issue at https://github.com/anthropics/anthropic-sdk-rust/issues. That tracker belongs to the SDK's repository, `anthropics/anthropic-sdk-rust`.